Richard Zhang, co-founder of Solvely, relayed what users say about the platform's interactive features, which are powered by Claude Sonnet. In Anthropic's case study, he said users report that concepts which usually take three to five days to understand from textbooks are grasped instantly with those features. Zhang also said that users who interact with visualizations spend more time on the platform and ask more questions, driving engagement and retention.